Secured Transactions, Conflict of Laws, Family Law and Trusts & Estates were standalone subjects on the MEE, one component of the traditional Uniform Bar Exam, but they are among the subjects that the NextGen Bar Exam does not test on their own. A NextGen candidate may still meet some of their concepts within integrated "foundational concepts and skills" questions. That account of the difference in scope comes from the law-student plugin's `bar-prep-questions` skill in Anthropic's claude-for-legal repository.